Yuki has added a security-checking helper to her startup's Claude Code plugin. Before sharing it, she wants evidence that it gets called up when someone asks for that kind of work.

The plugin-dev toolkit's agent-development skill calls this testing triggering: creating test scenarios to verify that an agent triggers correctly. Triggering depends on the agent's `description` field, which defines when Claude should use it. The skill recommends four steps:

1. Write the agent with specific triggering examples.
2. Use phrasing similar to those examples in the test.
3. Check that Claude loads the agent.
4. Verify that the agent provides the expected functionality.

Yuki names her trigger scenarios in the description, then types a request worded close to one of them. She confirms that the agent loads and looks at whether its work matches what she intended. The skill also includes `test-agent-trigger.sh` in its `scripts/` folder for testing whether an agent triggers correctly.